An IT lead at an architecture firm has deployed lists that say which MCP servers staff may use with Claude Code. Then a designer mentions adding a server through the desktop app, and the lead realizes he hasn't decided how far his lists should reach for servers added that way.

Claude Code has a setting for exactly that decision: `desktopMcpServersListScope`. It chooses where the managed MCP lists apply to servers added in the desktop app. The lists themselves are separate keys, such as `allowedMcpServers`, which allowlists the servers users can add, and `deniedMcpServers`, which blocks specific ones.

`desktopMcpServersListScope` works only in managed settings, meaning the settings the organization deploys. The designer cannot adjust it in `~/.claude/settings.json`, and it does not belong in a project's `.claude/settings.json` or `.claude/settings.local.json`. The IT lead includes it in the firm's managed configuration.